One link apiece is what it takes to bring Telegram, WhatsApp and Instagram to a MyChatBot AI sales agent, while a website gets a chat widget instead. The tools involved are:

- `get_channel_setup_link_instagram`
- `get_channel_setup_link_telegram`
- `get_channel_setup_link_whatsapp`
- `create_website_widget`

All four are part of the MyChatBot connector, which lets a business build and run its sales agent from a Claude chat.